**Three kinds of legal briefing from one command**

In-house counsel may want a morning overview of legal-relevant items, research on one particular legal question, or a fast summary while a situation develops. Anthropic's Legal Productivity Plugin covers all three needs with contextual briefings. For the developing situation, the user types `/brief incident` and gets a rapid brief. For the specific question, `/brief topic [query]` returns a research brief. For the morning overview, the form is `/brief daily`. All three are modes of a single slash command named `/brief`.